The escalation matrix in the practice profile template of Anthropic's `ai-governance-legal` plugin has a "When" column giving the trigger for handing each issue up. A standard-tier use case escalates on an ambiguous risk tier, and an elevated one when it falls outside approved categories. A high-tier case escalates for a new consequential AI product, biometric use or automated adverse decision. Vendor AI incidents escalate on data exposure or model failure affecting customers, and employee AI misuse on a policy violation with legal exposure. A regulator inquiry is always escalated, with the placeholder "GC + you immediately".